**What counts as content worth sending verbatim mid-task?**

*I've built agents for a while and avoid adding tools I can't justify. For a long Claude Fable 5 run, where's the line for `send_to_user`?*

That tool displays a message to the user exactly as written while the turn continues, so add it when your UX depends on exact content arriving before the task ends. Four cases qualify: a generated code snippet, a drafted message, a progress update with specific numbers (say, "412 of 900 files migrated"), and a direct reply to something the user asked mid-loop. An agent that only reports routine progress can usually go without it, as the model's own summaries are typically adequate there. Once the tool is in place, keep narration and internal reasoning out of it; routing those through `send_to_user` defeats the purpose.